# Handover memo: what the next owner of our Managed Agents service should know

You are inheriting a Go service and a Python job that both create Claude Managed Agents sessions. A session is an instance of an agent inside an environment. Four points aren't obvious from the code.

**Release status.** Managed Agents is a beta, identified by the header `managed-agents-2026-04-01`; the Python job calls it through `client.beta.sessions`. We run on the Claude API. The beta also covers Claude Platform on AWS, Claude Models on Google Cloud (Anthropic managed) and Amazon Bedrock. A move to Bedrock would take real work, since most standard session samples need changes there and some parts don't apply.

**Versioning.** The Go service pins its agent version on purpose. Pinning means passing an object with `type` set to `"agent"`, an `id` and a `version`; the Python form is `{"type": "agent", "id": agent.id, "version": 1}`. It fixes exactly which version runs and lets us stage rollouts of new versions independently. The Python job passes only the agent's ID string and so gets the latest version for each new session.

**Naming.** Searching the Go code for `agent` and `initial_events` will miss the fields, because Go and C# spell them `Agent` and `InitialEvents`. Java and PHP write the second one as `initialEvents`. It is the list of events that seeds a session at creation.

**Retention.** Sessions are stateful resources, and their transcripts stay until someone deletes them. Zero data retention (ZDR) doesn't cover this feature, apart from self-hosted Managed Agents under Legacy ZDR.